**`video-capturing-change` and `video-dimension-change` (Zoom Video SDK for Web)**

`video-capturing-change` reports the state of local video capture in the Zoom Video SDK for Web, and its `state` is `'Started'`, `'Stopped'` or `'Failed'`. A second video event, `video-dimension-change`, fires when a video's dimensions change and carries `width`, `height` and `type`. In the Zoom plugin's event-handling guide, the example handlers for both events log the values they receive.

```javascript
client.on('video-capturing-change', (payload) => {
  const { state } = payload;
  // state: 'Started' | 'Stopped' | 'Failed'
  console.log('Video capture:', state);
});

client.on('video-dimension-change', (payload) => {
  const { width, height, type } = payload;
  console.log('Video dimension:', width, 'x', height, type);
});
```